**Why a tool keeps its old policy after the toolset changes**

A developer reads an agent, switches its toolset to require approval, and sends the per-tool settings back unchanged. Those tools retain their earlier permission policy in the Claude Managed Agents beta on Amazon Bedrock, because settings that are read and resent keep the policy they showed. Holding their calls for approval requires putting this value on each one that names another policy:

```json
{"type": "always_ask"}
```

The resent settings are the toolset's `configs` entries, and editing `default_config.permission_policy` alone leaves them as they were.